**Where the server certificate gets used in an MCP tunnel**

Anthropic's check on a Claude Platform MCP tunnel (research preview) involves two things you supply in the manual flow: a CA registered in the Claude Console and a server certificate whose Subject Alternative Name (SAN) lists `*.<tunnel-domain>`. The certificate is not used to wrap the proxy's `:8080` listener, which carries plain WebSocket. It is used for a handshake performed within that WebSocket stream and verified against your CA, known as inner TLS.